A 200K context window was what enabled AI analysis of legal transcripts for Steno. In the company's earlier exploration of AI, the available large language models could not handle documents of that length. Once Claude's 200K context window came to market, the team knew the tools it needed were there, and it built a transcript analysis platform on Claude 3 Opus named Transcript Genius.